**A conversation during onboarding: where does the advisor run?**

Priya had just joined the team and was reading the agent's configuration. She asked Tomas what the advisor tool on the Claude API actually did.

Tomas explained that it was a beta feature, switched on with the header `advisor-tool-2026-03-01`. "Our cheaper, faster model is the executor. Partway through generating, it can consult a higher-intelligence model, the advisor. The advisor reads the conversation and sends back a plan or a correction, and then the executor continues."

"So we make a second API call to the advisor and feed the answer back in?"

"We don't. Anthropic runs the advisor server-side in its own inference pass, and the result returns to the executor as an `advisor_tool_result` block. It all stays within one `/v1/messages` request. The one exception is a turn that pauses mid-call, and we resume that with a follow-up request."

Priya wondered whether the team's system prompt steered the advisor.

"The advisor reads it, but only as part of the quoted transcript," Tomas said. "That transcript also has our tool definitions, earlier turns, tool results and whatever text the executor has produced so far in the turn. The advisor itself runs under a system prompt that Anthropic supplies."

"It can see our tool definitions. Can it call those tools?"

"No. It runs without tools and without context management."

She then asked about reasoning. Tomas said there were limits in both directions. The executor receives only the advice text and never the advisor's thinking. Going the other way, the team should not rely on the advisor seeing the executor's thinking blocks, because a plan written only there might not get through.